Kwame, a procurement lead at a manufacturer, knows the company has an existing discount. The engineers want to begin using Claude through their Google Cloud project this week and propose sorting out the pricing after the first bill arrives.

That order would cost the company money. With Claude Models on Google Cloud (Anthropic managed), discounts can't be applied to past usage. Usage is billed through Google Cloud Marketplace, and even what the engineers use while setting up, including Claude Code prompts, is billed.

Kwame should contact the company's Anthropic or Google Cloud account representative before anyone starts setup. Only after that should the admin begin the "Set up your account" steps in the docs, which run from subscribing in Google Cloud Marketplace to copying the workspace ID for developers.